Operator responsibilities in a Claude Managed Agents `self_hosted` environment, where tools execute in your own container, cover five standing tasks. You harden the container, for example by running non-root with a read-only rootfs and dropped capabilities. You restrict the sandbox's egress, since nothing limits it by default. You hold and rotate `ANTHROPIC_ENVIRONMENT_KEY`, the key to the environment's work queue. You run the tool process with least privilege, and you decide how logs are retained and redacted. Untrusted code adds a sixth task: one workspace and one environment for each trust boundary.